The CockroachDB plugin for Claude Code ships with 22+ structured skills spread across 9 operational domains. Its listing in the Claude plugin marketplace names four of those domains: onboarding and migrations, observability and diagnostics, operations and lifecycle, and security and governance. The skills come in addition to the plugin's three core MCP tools and its DBA (database administrator) agent.